Finding a meeting by date or keyword, pulling a snippet from its transcript or its AI-generated summary, and checking who took part are tasks Claude can handle through the Jump connector, listed in the Claude marketplace. The same connector supports semantic search over both meeting content and document content, as well as contact lookups, all drawing on data held in the user's Jump account.